A cost estimate for a Claude API model draws on five figures rather than one. Ordinary input is billed at the base input rate and generated text at the output rate. Prompt caching accounts for the other three: writing a prompt prefix to the 5-minute cache, writing one to the 1-hour cache, and cache hits and refreshes. Anthropic states every figure in US dollars per million tokens, a unit abbreviated MTok. A million tokens billed at $5 / MTok therefore cost $5.